**useAudioState and useVideoState in the Zoom plugin's call controls**

`useAudioState` and `useVideoState` are the `@zoom/videosdk-react` hooks behind the media buttons in the Zoom plugin's complete example. While `isCapturingAudio` is false, a "Join Audio" button calls `toggleCapture`. Otherwise a button calls `toggleMute`, with `isAudioMuted` choosing between the Unmute and Mute labels. The video button calls `toggleVideo()` and takes its label from `isVideoOn`.

```tsx
{!isCapturingAudio ? (
  <button onClick={toggleCapture}>Join Audio</button>
) : (
  <button onClick={toggleMute}>
    {isAudioMuted ? '🔇 Unmute' : '🔊 Mute'}
  </button>
)}

<button onClick={() => toggleVideo()}>
  {isVideoOn ? '📹 Stop Video' : '📷 Start Video'}
</button>
```